**Why doesn't Anthropic just apply one storage rule across every Claude API and feature? It'd make my life so much simpler!**

The features themselves have different storage needs. Some can work without storing customer prompts or responses, and those might be eligible for zero data retention (ZDR). The word "might" matters: needing no storage makes a feature a possible fit, and Anthropic's feature eligibility table is where you see which features an arrangement actually covers. Other features necessarily require storage in order to function. For those, Anthropic designs for the smallest possible retention footprint instead. Expect to evaluate retention one API or feature at a time.